**Q: How should I word the opening request for a credit review so I see the problems before anything in my model changes?**

List the steps, then close with an instruction to show exceptions first. This prompt for a Claude Cowork conversation assumes Claude has the deal folder and the S&P Global connector is enabled:

```
Acme Manufacturing — $25M revolver renewal, committee Thursday. Walk me through the credit before I touch the spread.

Steps:
• Pull three years of financials and peer spreads from S&P Global
• Read the underwriting workbook in the deal folder and flag where ratios trip policy
• Tell me which assumptions in the model don't match what's in the statements
• Give me a brief I can take into Excel — cell refs, what to change, why

Show me the exceptions before I touch anything.
```

The last line lets you review policy exceptions before any edit is made. The brief Claude returns carries cell references, what to change and why.